`generateSignature` is the Node.js helper in the Zoom Plugin's RTMS connection reference that builds the Zoom RTMS signature. It joins the client ID, the ID value (`meeting_uuid` or `session_id`) and the stream ID with commas, computes an HMAC-SHA256 over that string keyed with the client secret, and returns the digest in hex.

```javascript
const crypto = require('crypto');

function generateSignature(clientId, idValue, streamId, clientSecret) {
  const message = `${clientId},${idValue},${streamId}`;
  return crypto.createHmac('sha256', clientSecret).update(message).digest('hex');
}
```